Removing a cloud role or an authorization server from Claude Tag's Federated agent access takes effect on Claude's side within about a minute, after which Claude no longer uses it. The removal does not cancel what was already issued. A credential that AWS, Google Cloud, or the authorization server returned in an earlier token exchange, in return for Claude's signed identity token, stays valid with that provider or server until it expires.